Storing identifiers in place of inputs is a technique in `/claude-api build-eval` for production data that contains PII or is subject to forced deletion. The repo holds only an identifier for each case, and the runner (the script that executes the Claude app against each input) fetches the real input at eval time, so nothing sensitive lands on disk. A second route leaves the handling to the data's owner, who pulls a sample and anonymizes it personally.